An outage that is still going on is given a null duration, not zero, when a breakdown diagnosis is handed to production reporting in the Claude for Manufacturing plugin. The `safety_flagged` field is passed along too. No conversion step is needed, because the data already matches what `daily-production-report` reads, and that skill is the one that adds the diagnosis to the downtime log of the next report. The item handed over is the downtime record, emitted by the breakdown-diagnosis skill under the contract `shared/contracts/downtime-record.md`.